A Claude Tag session can sit unstarted in the queue of a self-hosted environment for as long as no runner picks it up. The admin's job in that case is to work out what is keeping the runners from claiming it, since the queued session begins when one does. Users shouldn't open a new Slack thread meanwhile, which would only line up a second session. The sign of this unclaimed state is Claude posting "Still waiting for available capacity" in the thread.